**Can Terraform handle the admin side of our Anthropic organization, like workspaces, who belongs to them and CI identities?**

Yes. The beta `anthropics/anthropic` Terraform provider includes these organization resource types:

- Workspaces and membership: `anthropic_workspace` and `anthropic_workspace_member`.
- Service accounts: `anthropic_service_account` and `anthropic_workspace_service_account`, which adds a service account to a workspace.
- Workload Identity Federation: `anthropic_federation_issuer`, `anthropic_federation_rule` and `anthropic_federation_rule_workspace`.
- External keys: `anthropic_external_key`.

On the Claude API, these need an organization-level credential, such as a login with the `org:admin` scope. An Admin API key covers only workspaces, workspace members and external keys among these types. The Terraform Registry lists any further types along with the data sources.